**I've been assuming Claude Mythos 5 is a separate, bigger model than Claude Fable 5. Is that right?**

No. According to Anthropic, Claude Mythos 5 is the same underlying model as Claude Fable 5. What sets Mythos 5 apart is that its safeguards are lifted in specific areas, and it goes to participants in Project Glasswing. Fable 5 is the version that Anthropic says it made safe for general use and opened to all customers. Each has its own model ID: `claude-mythos-5` for Mythos 5 and `claude-fable-5` for Fable 5.